**Surely `apiKey` on the Bedrock client is only for Anthropic-issued keys?** *Our TypeScript code passes an Amazon Bedrock bearer token there and it looks like a bug.*

That code is correct. On the `AnthropicBedrock` client, the API key option is where a Bedrock bearer token belongs:

```typescript
import AnthropicBedrock from "@anthropic-ai/bedrock-sdk";

const client = new AnthropicBedrock({
  apiKey: "your-bearer-token",
  awsRegion: "us-west-2"
});

const message = await client.messages.create({
  model: "us.anthropic.claude-opus-4-6-v1",
  max_tokens: 1024,
  messages: [{ role: "user", content: "Hello!" }]
});
```

Python does the same with `AnthropicBedrock(api_key="your-bearer-token", aws_region="us-west-2")`, followed by the usual `client.messages.create`. Claude Opus 4.6 doesn't support API version `2026-10-21` on Bedrock and can return a 400 error for it, so install `npm install @anthropic-ai/bedrock-sdk@0` or `pip install -U "anthropic[bedrock]<2"` and pin the version.